**Who does what: the human and Claude under the code-migration skill**

The `code-migration` skill, part of Anthropic's Claude Code Migration Kit (GitHub repository anthropics/code-migration-kit-with-claude-code), splits a language migration between Claude and a human and reserves certain acts for the human.

| Moment | Claude's part | The human's part |
|---|---|---|
| No `migration/` directory yet | Run `prompts/00-feasibility.md`, write the report, give the verdict, stop | Kick off the next phase |
| Step 1 rulebook | Survey the codebase for the facts | Make the policy decisions |
| Step 1 signed off | Confirm that `.claude/settings.json` is in place | Install it from `templates/settings.json` |
| Target typecheck is cheap | Ask for the edit | Remove the relevant denies from settings.json |

A "migrate now" verdict does not license Claude to open Step 1 in the same session. Step 1 waits for sign-off on both feasibility and the judge, the check that runs against old and new code alike. Claude then adapts a `scripts/depmap_*` script for the source ecosystem (`prompts/01`), copies `templates/RULEBOOK.md` to `migration/RULEBOOK.md`, drafts it jointly with the human, and runs `prompts/02` for the gap inventory. Each ends at its own gate.

The settings file is off limits to Claude twice. Claude is never to install it, and `prompts/03-stress-test.md` verifies that the installation happened. Claude is also never to edit it. Before translation starts, the skill has Claude check the "referee price": a cheap typecheck in the target language means Step 4 (compile) dissolves into Step 3 (translate), and that edit is the human's act at the gate.

At any gate, Claude may recommend "Don't migrate" or "stop here". Progress is to be reported as burndown numbers from `queue_runner.mjs status`, not as prose.